**Settings to hold steady across cached Claude requests**

Keeping cache hits in a Claude API app that uses tools, images or thinking means leaving several settings alone between requests. Tool use settings should stay unchanged, and so should the presence or absence of images. The thinking mode and the extended-mode budget matter because that configuration is rendered into the prompt: altering either one discards cached message prefixes and can discard cached system prompts and tools. Changing `output_config.effort` can do likewise. Prompt caching calls this loss invalidation.